Product managers at a toy manufacturer want their Claude activity timeline to say which brief or sketch an entry refers to. The developer currently asks people in chat to match entries to documents by hand.

The Compliance API can resolve the name in a second call. Activity Feed entries about files, project documents, and artifacts carry no name or title, but they can carry an ID with one of these prefixes:

- `claude_file_*` for a file
- `claude_proj_doc_*` for a project document
- `claude_artifact_version_*` for an artifact

Passing that ID to the matching metadata endpoint returns what the timeline needs. This call requires a Compliance Access Key with the `read:compliance_user_data` scope, which differs from the `read:compliance_activities` scope used to read the feed.

Two cases cannot be resolved: the file, document, or artifact has been deleted, or the activity has no such ID. The timeline needs a placeholder label for both.